Point a cache probe at a scratch environment whenever the request it sends includes tools that mutate state. A cache probe is the script that tests Claude API prompt caching by sending one representative request twice. Because that request is a real one from the project, running the probe may execute the project's tools, and a tool that writes, updates or deletes something would then make its change in whatever environment the probe targets. The run also spends real tokens.